**The Privacy Counsel Plugin in Claude for Legal**

Anthropic's GitHub repository anthropics/claude-for-legal includes a plugin for in-house privacy teams, the Privacy Counsel Plugin, whose directory and command prefix is `privacy-legal`. It supports four workflows: reviewing data processing agreements (DPAs), drafting responses to data subject access requests (DSARs), generating privacy impact assessments (PIAs), and analyzing the gap between a regulation and existing policy. All of them draw on a team practice profile, which the plugin learns from the team's actual privacy policy, its DPA template and a reference PIA.

The work is divided among eight skills, and each has a command of the same name under the `/privacy-legal:` prefix. They are `cold-start-interview`, `use-case-triage`, `dpa-review`, `dsar-response`, `pia-generation`, `reg-gap-analysis`, `policy-monitor` and `matter-workspace`.

The plugin's README sets a firm boundary on what these skills produce: "Every output is a draft for attorney review — cited, flagged, and gated — not a legal conclusion." Under that division of labor, the plugin reads the documents, applies the team's playbook, finds the issues and drafts the memo. A lawyer then reviews, verifies and decides.

Three safeguards described in the README support the lawyer's review. Citations carry a tag showing where they came from, so a reviewer can tell which ones came from a research tool and which still need checking. Privilege markers are applied conservatively, with the aim that nothing is waived by accident. Consequential actions, namely filing, sending and executing, are gated behind explicit confirmation.